Royalties at a small board-game publisher follow a different contract for every designer, and the sales figures sit in a private ledger service. The accountant would like to ask Claude what a given designer is owed this quarter.

Custom business logic, internal APIs and proprietary data call for user-defined client tools on Claude Platform. The developer writes a schema for each operation, such as reading sales or applying a contract's formula. Claude receives only that schema and the returned results, never the implementation.

Two responsibilities come with this choice. The application runs each tool, and it drives the agentic loop, the cycle of request, tool call and result. It sends the `tools` array with the user message. While `stop_reason` is `"tool_use"`, it executes the `tool_use` blocks and sends a new request holding the original messages, the assistant's response and a user message with the `tool_result` blocks.